**Q: I'm fairly new to Python. If my program asks Claude to summarize the chat behind the scenes, won't the chat freeze until that finishes? And will the script hang when I quit?**

Neither happens in the Claude Cookbook's "Session memory compaction" recipe, which uses the Anthropic Python SDK. Its `InstantCompactingChatSession` class maintains session memory, a running summary of the conversation, and runs the memory updates on a `threading.Thread`. Because the update executes in the background, it doesn't block the chat.

The class also uses daemon threads, so unfinished background work doesn't prevent the program from exiting. The constructor reserves a slot for the thread:

```python
import threading

# inside InstantCompactingChatSession.__init__
self._update_thread: threading.Thread | None = None
```

The recipe requires Python 3.11 or higher; familiarity with threading is helpful but not required.